A chief operating officer will not approve a migration budget on a rough guess. He wants numbers drawn from his company's own environment before signing anything.

Caylent, a cloud consultancy working on AWS, addresses this by running Caylent Accelerate before a contract is signed. Accelerate is its agentic delivery system, a pipeline of specialized Claude agents. In this pre-sales use it produces three things: a complexity breakdown, a time estimate and projected savings.

According to Anthropic's case study of Caylent, the analysis takes hours rather than weeks, so the first sales conversation starts from evidence. The speed also matters to Caylent itself. Of its earlier manual assessments, the team said that human bandwidth "set a hard ceiling on how many engagements we could accurately scope."